**Troubleshooting: `Error: Tool 'wait' not found` with the SDK tool runner**

**Symptom.** An application drives the Claude API through the tool runner, the beta SDK helper that executes tool calls and returns their results automatically. Claude calls a tool named `wait`, and the answer it receives is an error such as `Error: Tool 'wait' not found`.

**Cause.** The wait tool belongs to async tools, a Messages API feature that allows Claude to carry on with its work while a slow tool is still running. The tool runner has no support for that feature. It treats a call to the wait tool like a call to any tool it doesn't know and replies with its unknown-tool error.

**Fixes that don't work.**

- *Declaring the tool function async.* In Python, for example, you can pair `@beta_async_tool` with `async def` when using the async client. That is an async function in your code, which is unrelated to the API feature. Under the runner, Claude still waits for each tool to return its result.
- *Returning a "still running" result.* A tool function inside the runner has no way to return a result that reports the tool as still in progress.

**Resolution.** Choose between two designs. If Claude must keep working during a slow call, stop using the runner and write the tool loop yourself, since that is how async tools are used. If it is acceptable for Claude to pause for each result, keep the runner and leave async tools out.